**What triggers the 400 when on-demand compaction meets a thread**

Two request contents make the Claude Messages API return 400 alongside `thread` (message threads, beta): a `compaction` parameter, and a `compaction` block that bears a `signature`. Both trace back to compaction on demand, the sole source of that `signature`, which threads don't support. Its beta header is a separate matter. A client that sends `compact-2026-09-04` on every call doesn't have to strip it for threaded requests.